Enterprise organizations that set their own limits on how long Claude data is kept now have most of their Cowork scheduled task runs included under those limits. Some runs remain outside the coverage, since Anthropic described it as applying to most runs and not all of them. The news came on December 8, 2026, in the Claude changelog entry titled "Custom data retention now covers most Cowork scheduled task runs."